**Could someone show a sensible `match` for Claude API errors in Rust? I want rate limits, then "my request was bad", then everything else.**

Use guards on `CallError::Api`, ordered from narrow to broad. Here `err` is the `CallError` that a failed call returned:

```rust
match err {
    CallError::Api(error) if error.kind() == ApiErrorKind::RateLimit => { /* 429 */ }
    CallError::Api(error) if error.is_client_error() => { /* any other 4xx */ }
    CallError::Api(error) => { /* any remaining error response */ }
    _ => { /* timeout or connection failure */ }
}
```

`kind()` compared with an `ApiErrorKind` picks out one HTTP status, `is_client_error()` matches every 4xx, and the unguarded arm matches every error response. A 429 is itself a 4xx, so swapping the first two arms would send rate limits to the wrong branch.